`cma-sandboxes`, one of two Helm charts in the release archive of self-hosted Claude Managed Agents, goes into the Kubernetes namespace `cma`. Install it from the archive's top directory:

```bash
helm install cma kubernetes/chart --namespace cma -f cma-values.yaml --wait
```

Before running the command, copy the `release` line from the server's values file, `cma-server-values.yaml`, into `cma-values.yaml`. Without that line, the chart refuses `helm upgrade`.